# Worked example: following a share count change through to valuation

The model-update skill belongs to the earnings-reviewer agent plugin in Anthropic's anthropics/financial-services repository, in the file `plugins/agent-plugins/earnings-reviewer/skills/model-update/SKILL.md`. It takes new data, such as quarterly earnings, management guidance, macro changes or revised assumptions, and uses it to adjust estimates, recalculate valuation and flag material changes. This example follows one input through that process.

Suppose a company's quarterly report shows that its share count has changed after a buyback. The skill singles this item out: share count matters, because buybacks, or dilution from stock compensation or converts, can materially affect earnings per share (EPS). Claude therefore updates the share count in the model and revises the EPS estimates.

The Valuation Impact step then recalculates valuation with the updated estimates, using this template:

```
| Valuation Method | Prior | Updated | Change |
|---|---|---|---|
| DCF fair value | | | |
| P/E (NTM EPS × target multiple) | | | |
| EV/EBITDA (NTM EBITDA × target multiple) | | | |
| **Price Target** | | | |
```

NTM means next twelve months, and DCF means discounted cash flow. The P/E row multiplies NTM EPS by a target multiple, so a revised EPS figure feeds directly into it. The EV/EBITDA row starts from a different input, multiplying NTM EBITDA by its target multiple. Every row, including DCF fair value and the price target at the bottom, shows the prior figure, the updated figure and the change between them.